In the Realize Plugin for Claude, the campaigns component lists Realize campaigns and lets a user inspect them along with their creatives and items. It is meant to be used only after an `account_id` has been resolved. That identifier is captured by the plugin's accounts component and is required by the other Realize MCP tools that the plugin relies on.